**Q: I'm new to anthropics/commerce-agents. To hook it up to our store's systems, is it true that I just implement one class?**

Yes, one abstract backend class per role. A shopping agent needs an implementation of `StorefrontBackend`, defined in `shopping_agent/backend.py`, and a merchant agent needs an implementation of `MerchantBackend`, defined in `merchant_agent/backend.py`. If you deploy both roles, you implement both classes. That backend is the only point of contact, since nothing else in the agent reaches the deployment's systems. The data flowing back is treated carefully as well: everything a backend returns is fenced before the model reads it.